A computer science student, Tomás, has a fresh laptop and a weekend free to try running agent sessions locally. Before cloning anything, he wants the list of what must be installed and how to sign in.

The self-hosted Docker sandbox demo in Anthropic's claude-quickstarts repository needs four things. Docker runs the per-session containers. `jq` is used to read resource IDs from the demo's lockfile, `claude-lock.json`. The `ant` CLI must be version 2.0 or later, and Homebrew installs it. The fourth is authentication, done in either of two ways: running `ant auth login` once, or exporting `ANTHROPIC_API_KEY` in the shell.

```sh
brew install anthropics/tap/ant
ant auth login
```

With those in place, Tomás changes into `managed-agents/self-hosted-sandboxes/docker` and follows the setup by hand, or runs `claude "help me set up and run this self-hosted sandbox demo"`.